**I've always just read the first item of the response content to get Claude's reply. Is that what the knowledge graph notebook does?**

No. The Claude Cookbook knowledge graph guide selects the block by type instead of by position. After calling `client.messages.create` in the Python SDK with `claude-sonnet-5-5`, it searches `response.content` for the first block whose type is `"text"`:

```python
text_block = next((b for b in response.content if b.type == "text"), None)
if text_block is None:
    raise ValueError(f"No text block in response (stop_reason={response.stop_reason})")
return text_block.text
```

When a text block exists, the function returns its `text`. When none does, `next` yields `None`, and the code raises a `ValueError` whose message includes `response.stop_reason`, so you can see why the response ended without an answer.